The `jwks` attribute of `anthropic_federation_issuer` can hold inline signing keys for a Claude API federation issuer, but setting inline keys there is best avoided. They rotate only when you change the Terraform configuration. Let the issuer find its signing keys through OIDC discovery instead, as this GitHub Actions issuer does:

```hcl
resource "anthropic_federation_issuer" "github" {
  name       = "github-actions"
  issuer_url = "https://token.actions.githubusercontent.com"
}
```